`ZoomVideoSdkEventListener` is the event listener that a Flutter app registers in the second step of the Zoom Video SDK lifecycle recommended by the Zoom plugin, a partner-built Claude plugin in Anthropic's knowledge-work-plugins GitHub repository. The same step also registers app state handlers. It sits between two calls: it follows SDK initialization with `initSdk(initConfig)` and precedes joining the session with `joinSession(joinConfig)`.